**Google Cloud: does it matter who manages the Claude deployment for token counting?**

*We're choosing between the Anthropic managed and Google managed flavors of Claude on Google Cloud. Our router measures prompt size before picking a model, and I'd hate to lose that by choosing wrong.*

Either choice keeps it. Token counting, the feature that estimates the input tokens in a message before it is sent to Claude, is available through the Messages API for all models on Claude Models on Google Cloud (Anthropic managed). The same is true on Claude Models on Google Cloud (Google managed).

Model routing is one of the uses token counting is meant for. Since neither Google Cloud option narrows the list of supported models, availability of this feature doesn't need to drive your decision.